There is no launcher script to blame at this plant nursery. Its garden-advice agent uses a single Python process that fetches jobs and runs them, yet sessions with saved customer notes keep failing with `the work item carried no sessions token`.

For a Claude Managed Agents (beta) self-hosted worker, the message means that the per-session `secret` needed for memory stores didn't reach the worker. It has two possible causes. One is a spawn script that didn't forward `ANTHROPIC_WORK_SECRET` into the sandbox. The other is that memory on self-hosted environments isn't enabled for the organization.

The nursery runs an in-process worker, where `EnvironmentWorker.run()` polls and runs in one process. When such a worker still logs the message, the remedy is to contact support. Go workers surface the same condition as `ErrSessionMemoryNoToken`.